Tessa sells handmade candles online and at markets. Her money arrives through a Shopify store, a Square reader, and the occasional PayPal payment, while supplies go on a business credit card. Every month she exports spreadsheets from each one and pastes them together before touching her books.

Intuit QuickBooks in Claude, the QuickBooks plugin available in the United States on web and desktop, offers a way around the spreadsheets. Once her QuickBooks account is connected to the plugin, Tessa can ask Claude to help her connect her bank accounts and cards. She can also bring in sales from services like Shopify, PayPal, Stripe, and Square. The order matters: the QuickBooks connection comes first, made by signing in with her Intuit account on first use, and bringing in transactions follows. Some features depend on her QuickBooks plan.